A bucket for EFS customer-owned storage (Enterprise Frontier Safeguards, in beta) holds a workspace's Sealed Safety Data in your own AWS account. That Amazon S3 bucket should not also serve as the bucket for Enterprise Frontier Safeguards on Amazon Bedrock. An organization running both keeps the Bedrock setup in a different bucket.